The code-modernization plugin's live progress pane uses two labels for built modules that need checking. `not verified yet` marks a module that is built but that nothing has checked. `changed since verified` marks one whose notes or test reports changed after its check. In either case the next step the pane shows is the verify command, `/code-modernization:modernize-verify`, before the next module is started.